**Q: Some of our risky code only runs when an admin turns on an option. The Claude Security plugin's Early Reachability Audit will skip that, won't it?**

It won't. The Early Reachability Audit computes reachability regardless of configuration, and it treats every configuration-gated branch as takeable. Its reasoning is that the operator, not the attacker, chooses the configuration, and deployments in the field run all of them.

The option is still noted. Whatever options a path requires are recorded as metadata, but they are never used to prune the path. So sensitive or complex code behind an admin toggle is mapped like any other code if it is reachable before authentication, without victim interaction, or before the protocol state transition that should gate it.